An agent that runs daily but covers the past 14 days will report largely the same content each time. Three fixes are available: shrink the window, run less often, or attach a memory store that records what has been reported already. Claude puts these to the founder in a single question during the interview, so a mismatch between frequency and data window is settled immediately. Anthropic's launch-your-agent skill, which builds agents on Claude Managed Agents, calls this the cadence vs lookback consistency check.